Frustrated that popular clients ignore the tool categories his server publishes, Dmitri plans to ask a Model Context Protocol (MCP) community group to make support for his scheme mandatory and write it into the protocol.

The MCP Progressive Disclosure Working Group covers his topic, which is organizing MCP primitives (Tools, Resources, Prompts, Tasks) beyond flat lists, but it cannot grant either request. Approving spec changes is out of its scope: the group has no authority to approve protocol changes, and its recommendations flow through the SEP process. Implementation mandates are also out of scope, so the group can document patterns but cannot require specific client or server behavior.

Dmitri can bring his scheme to the group as a use case and an approach to evaluate. The group could document it as a pattern, while any change to the protocol itself would have to go through the SEP process.